**Programmatic tool calling (PTC)**

Programmatic tool calling, or PTC, runs tools inside a program that the model writes. Large tool results are thereby prevented from entering the context window at all. For agents built on Claude, it is a different approach to tool bloat than tool-result clearing in the Claude API. Clearing acts later: results first enter the context, and old, re-fetchable ones are then dropped while the record of each call is kept.